**Manual cleanup after a mid-stream Claude fallback**

When a stream switches to a fallback model midway, Python, TypeScript, and Ruby applications must trim that turn themselves before resending it. The blocks to omit sit ahead of the final handover marker (the `fallback` block): any thinking, `connector_text`, all `tool_use` blocks, and resultless `server_tool_use` blocks. The reason is that the beta client-side refusal fallback middleware in these three Claude SDKs strips the markers and nothing else from the turn.